Compliance API setup has a shared first step, enabling the API, and then branches by organization type. A Claude Enterprise organization goes on to create a Compliance Access Key in claude.ai. A standalone Claude Console organization on the Claude API creates a new Admin API key, which reaches the Activity Feed. Claude Platform on AWS and Claude Models on Google Cloud (Anthropic managed) organizations are finished after enablement and create neither key. Linked Claude Console organizations that have accepted the Enterprise Frontier Safeguards and Enterprise Data Controls terms skip these steps.